**Q: I'd like to list my NuGet package in the MCP Registry, but I'd rather not clutter my README with some verification tag. Does it have to be visible?**

It has to be in the README, but it can stay out of sight. The MCP Registry (in preview) verifies ownership of a NuGet package by finding an `mcp-name: $SERVER_NAME` string in the package README, and that string may be hidden in a comment:

```markdown
# Azure DevOps MCP Server

This MCP server manages Azure DevOps work items and pipelines.

<!-- mcp-name: io.github.username/azure-devops-mcp -->
```

Whether hidden or visible, `$SERVER_NAME` MUST match the server name in `server.json`, the file describing your Model Context Protocol (MCP) server. Use the `name` value, not the NuGet identifier `Username.AzureDevOpsMcp`, and don't attach a trailing period, which prevents the match.